**Recipe: a Python lint script for multiagent configurations**

Several rules for Claude Managed Agents multiagent sessions (beta) can be checked before calling `client.beta.agents.create()`. The function below works on a team's own summary records, one dictionary per agent, and makes no API calls. `roster` mirrors `subagents.predefined_agents`, the agents a coordinator may spawn.

```python
def lint(coordinator_allow, roster):
    problems = []
    if len(roster) > 20:
        problems.append("more than 20 roster entries")
    if sum(a["is_self"] for a in roster) > 1:
        problems.append("self listed more than once")
    for a in roster:
        if a["is_self"]:
            continue
        if a["has_multiagent"]:
            problems.append(f"{a['name']}: nested delegation")
        allow = a["allow"]  # set of allowed_domains
        if allow and not allow & coordinator_allow:
            problems.append(f"{a['name']}: disjoint allow-list")
        elif not allow <= coordinator_allow:
            problems.append(f"{a['name']}: allow-list exceeds coordinator's")
    return problems
```

**Size and `self`.** A roster holds up to 20 entries, of which at most one is `{"type": "self"}`, the coordinator itself.

**Nested delegation.** Sessions support a single level, so an agent on a roster must not have a `multiagent` field.

**Disjoint allow-list.** This is the severe web case. With no overlap between the agent's `allowed_domains` and the coordinator's, the tool is still present, but each `web_search` or `web_fetch` call fails with `url_not_allowed`.

**Allow-list exceeding the coordinator's.** The effective allow-list is the intersection of the layered lists, so domains that the coordinator does not allow drop out. Trim the agent's list until it is a subset of the coordinator's, or add the domain to the coordinator.

The script compares domains as exact strings and assumes the coordinator has an allow-list. It ignores `blocked_domains`, which combine as a union and can restrict calls further.